The system prompt for a greenhouse irrigation advisor has grown into a numbered checklist: read the soil moisture, compare it with the forecast, look up the crop, then choose a watering time. The advisor runs on Claude Sonnet 5.6, and the developer keeps appending steps whenever a grower reports an odd case.

The better move is usually to shrink the checklist. On current Claude models (Claude 4.6 and later, plus Claude Haiku 4.5), a general instruction such as "think thoroughly" often produces better reasoning than a step-by-step plan written by hand. Claude's reasoning frequently goes beyond what a human would have prescribed. The developer keeps the goal and the sensor data in the prompt and replaces the procedure with a broad request:

```text
Here are today's sensor readings, the forecast, and the crop list.
Recommend a watering schedule. Think thoroughly.
```